**Is agentic coding only a payoff for engineering teams, or does Anthropic see gains elsewhere too?**

Anthropic's 2026 Agentic Coding Trends Report sees gains in both places. For engineering, it claims that teams which master agent coordination across the software development lifecycle can ship features in hours instead of days. Beyond engineering, it says companies that extend agentic coding to less technical roles stand to unlock productivity gains across their whole organization. Anthropic presents both as examples of the widening gap between organizations that adopt agentic coding early and those that move late.